Priya is the only product manager at a company that makes scheduling software for dental clinics, and her plan for the next half year no longer matches what the team is building. She wants help redoing it.

The roadmap-update skill is made for this job. It belongs to the Product Management plugin in Anthropic's GitHub repository anthropics/knowledge-work-plugins, and its purpose is to update, create or reprioritize a product roadmap. The plugin is primarily designed for Cowork, Anthropic's agentic desktop application, though it also works in Claude Code. It is installed with:

```
claude plugin marketplace add anthropics/knowledge-work-plugins
claude plugin install product-management@knowledge-work-plugins
```

Priya then types the command followed by a description of the update she wants:

```
/roadmap-update rework our plan for the next half year
```

That free text fills the skill's argument, whose hint reads `<update description>`.